**An acceptance test that expects too much**

A mining company's QA engineer writes two checks for a new transcript importer: every Cowork conversation that a volunteer remembers must be listed, and every listed conversation must be fully readable. Both checks fail.

The Compliance API's local session list, for Claude Enterprise organizations, includes a session only when at least one of its Claude API calls was captured. Conversations that ended before capture started for the organization are absent. A session that was already running at that point is listed, with `created_at` set to the time of its first captured call.

Being listed also does not promise complete content. Individual messages in a transcript can be marked as unavailable, for example when Anthropic's data-handling policies withhold them. A realistic test uses conversations started after capture began, allows for the short processing delay (typically minutes), and accepts unavailable messages.